The `set` method under `client.beta.organization.spend_limits` in the Python SDK takes a `scope` that names one user and an `amount`, and it writes a spend limit override for that member. `amount` is a string in minor units of the organization's billing currency. For USD those units are cents, which makes `"75000"` equal to $750.00. The method is part of the Spend Limits API, works only for Claude Enterprise organizations, and needs an Enterprise Admin API key with `write:spend_limits`.

```python
import anthropic

client = anthropic.Anthropic()

spend_limit = client.beta.organization.spend_limits.set(
    scope={"type": "user", "user_id": "user_01AbCdEfGh"}, amount="75000"
)
print(spend_limit.amount)
```